Before changing any settings, a security analyst at a media company wanted proof that her colleagues' Claude login failures came from two different email values. Her company uses PingOne with a Claude Enterprise plan and SCIM provisioning (Console organizations with SCIM can use the same check).

In PingOne Admin she opens Connections → Applications → [Claude app] → Attribute Mappings. There she finds the attribute mapped to `emails[primary].value` or `email` and notes which PingOne user attribute is its source; this is what SCIM provisioning sends. In the same app she opens the SAML or OIDC tab, finds the attribute or claim mapped to `email`, and notes its source too; this is what single sign-on asserts. Two different PingOne attributes confirm the SSO/SCIM email mismatch, since Claude requires both emails to match exactly.